**To trim my coding agent's bill, which do I try first: cheaper helper models or a lower effort setting?**

Compare against lower effort first, at least when the helpers are Claude Haiku 5.5. Anthropic tested this on an internal coding benchmark run on Claude Managed Agents. Claude Opus 5.5 at `medium` was given Claude Haiku 5.5 subagents and a short delegation prompt. Cost per attempt fell by 32%, and the pass rate fell by about 4 percentage points (95% interval 1.3 to 7.1).

A mix of `low` and `medium` effort with no subagents would give about the same result at that cost. On that benchmark, the Haiku 5.5 subagents were an alternative to lowering effort rather than an improvement on it.